For a rough count of the people using Claude for Excel, PowerPoint, Word, and Outlook, the add-in reduces each user's email to an integer between 0 and 29 by way of a SHA-256 hash. One address maps to the same integer every time, but several people can land on the same one, so the count is only approximate, and the number does not reveal the address. In an organization's OpenTelemetry collector this value appears as `user.bucket`, and only for users signed in with a Claude account, Claude for Government, or the Enterprise Admin Console.